**An agent that should remember yesterday's session**

Say an agent on a self-hosted Claude Managed Agents server should pick up today what it noted in an earlier session. The hosted guide on agent memory covers the feature itself. Who operates the workers decides whether you have an extra task. When you run them, for example in an environment created with the admin CLI `cma-server-admin`, give those workers a directory they can write to at the path `/mnt/memory`.